**Q: I'm writing an MCP server. Which responses have to carry a cache lifetime, or is it optional everywhere?**

Under SEP-2549, "TTL for List Results", a Model Context Protocol proposal created 2026-04-09 with status Final, it is mandatory on five methods. Servers MUST provide `ttlMs`, a time-to-live in milliseconds that tells the client how long the result may be considered fresh, on results returned by:

- `tools/list`
- `prompts/list`
- `resources/list`
- `resources/read`
- `resources/templates/list`

Despite the proposal's title, `resources/read` is covered along with the four list methods. SEP-2549 is kept as a historical record of the accepted design and doesn't reflect later protocol changes, so check the current MCP specification and its changelog for authoritative requirements.